Your own server is the intermediary in a secure application built on Claude. It receives requests from the web or mobile app, communicates with the Anthropic API using the securely stored API key, and receives the API's response. It then forwards the generated text back to the client application, where the text appears in the user interface. The client never calls the Anthropic API directly, so the secret key stays out of client code.